Some API providers do not support server-side fallbacks, which Anthropic's Ruby SDK began supporting for refusals on 2026-06-09 in version 1.47.0. A default option for server-side fallbacks and more client-side fallback credit token types followed on 2026-07-24 in version 1.59.0. For the providers that lack the server-side feature, the Ruby SDK's answer is the client-side fallbacks middleware, released in version 1.54.0 on 2026-07-01.